**When log lines that identify people reach your collector**

Log lines from a self-hosted Claude Managed Agents server can identify people, so it helps to know which systems receive them. The first is whichever system runs the server, such as Docker, Kubernetes, or a service manager, because it gathers the standard error stream. Your OpenTelemetry collector is a second recipient only if you opt in. The opt-in is `OTEL_LOGS_EXPORTER` with the value `otlp`.